Omar is writing allow rules for two groups of Windows machines at a port authority. Office PCs get Claude Desktop from the download site, and terminals on a closed network get the offline installer. He expects to need different values for each group, and new ones after each release.

One set covers his whole Claude for Government fleet. The Claude Desktop `.msix` package is identified as follows:

| Identifier | Value |
| - | - |
| Package name | `Claude` |
| Package family name | `Claude_pzs8sxrjxfjjc` |
| Publisher display name | Anthropic, PBC |

The download-site package and the offline installer share these identifiers, which stay the same across versions and architectures. In AppLocker or App Control for Business, Omar allows the app by publisher or by package family name and lets the rule match any version.